**As cloud admin, I assumed Enterprise Frontier Safeguards only cares about our Claude organization. Why am I on the request list?**

The Enterprise Frontier Safeguards (in beta) application asks about more than the organization that applies. Cloud admins collect the IDs of your other Claude organizations, and of the AWS accounts, Google Cloud projects and Azure subscriptions that use Claude. For Google Cloud, provide project numbers. Work out how each account is used as well: when a cloud account gets linked in the application, the Verification Portal can ask whether it's for internal use or customer use. Changing that answer afterward can take a support request.